**What will I see after a user deletes their project?**

*Chatty question, sorry! I'm writing tests for our Claude Enterprise Compliance API client and want one for "user deleted the project." What should I assert?*

Write two tests, since the result depends on the project kind. When a user deletes a classic project (`is_coordinated` is `false`), it stays listed, so assert that it is present with `deleted_at` set. When a user deletes a project in the new projects experience (`is_coordinated` is `true`), the API stops returning the project and its files, so assert their absence. That project's remote sessions, which it holds in place of chats, are deleted with it.